**ARNs in `inferenceModels` and `labelOverride`**

`inferenceModels`, the model list key of Claude Desktop on 3P (third-party inference), accepts more than Amazon Bedrock inference-profile IDs. Application-inference-profile ARNs and provisioned-throughput ARNs are valid entries too. An ARN entry should be paired with a `labelOverride`, which makes the model picker display a readable name where it would otherwise display the raw ARN.